Before a product launch, a head of sales enablement asks what it takes for part of his company's generated brand guidelines to earn the top rating, so that reps can act on it.

The Brand Voice plugin, built by Tribe AI for Claude Cowork, calls that rating High confidence: well-supported and actionable. Its scoring methodology requires a guideline section to meet at least 3 of five criteria:

- 3+ corroborating sources
- explicit guidance in at least one source classed as AUTHORITATIVE
- consistency across document and conversation analysis
- specific, actionable instructions, not just vague principles
- no unresolved conflicts

All five are not needed. The methodology's example is the voice attribute "Confident but not arrogant", which appears in the official style guide, is demonstrated in email templates, and matches patterns in top performer calls.